`inferenceBedrockProfile` is a string key in the managed configuration of Claude Desktop on 3P (third-party), listed among the Bedrock connection settings and available since version 1.2581.0. The app labels it "AWS profile name". Its value is the AWS named profile from which the app takes its inference credentials. The key is consent-required: by default, a value from a bootstrap server waits for the user's approval, unless machine-scoped device management set that server's address.